A company-wide newsletter is written with `examples/company-newsletter.md` as the guide, answers to frequently asked questions with `examples/faq-answers.md`, and Progress/Plans/Problems team updates with `examples/3p-updates.md`. Anything that doesn't explicitly match one of those three falls to `examples/general-comms.md`. These four guideline files are the ones that Claude is told to load from in internal-comms, the example skill for internal communications on Anthropic's Agent Skills page.